**Q: If I ask Claude for Manufacturing to do "just the systems part" of setup, it'll show me how to connect SolidWorks right then, won't it?**

It won't. For an unsupported system, Step 1 of the onboarding skill has Claude say only something like "No supported connector for SolidWorks. I'll run it on exports for now and look at connector options at the end," and record the name for Step 12. Claude does not search, describe setup steps or mention the `custom-connector` skill at this point. Step 12, which covers connector options, is not pulled forward for "just the systems part." The options come after the gaps list, the list of what is still missing, or when you ask for them by name, as in "what are our connector options."